**`BetaComplianceReviewCase` object (Claude API, beta)**

`BetaComplianceReviewCase` is the object that represents a compliance review case in the Claude API. It records messages belonging to an organization that Anthropic flagged and then sent to the organization so that it can review them. The object refers to those messages by ID only: the content of the messages is not part of it. The beta Get Review Case endpoint, `GET /v1/compliance/review/cases/{case_id}`, returns one of these objects.